Yesterday a colleague at a camera rental shop deployed the AWS stack for a new bucket and then went on leave. The developer who picks up the task sees a screen offering three ways to create resources and wonders where to resume.

That screen is **Create in AWS**, a step in the Claude Console's **Connect storage** dialog for customer-owned storage in Enterprise Frontier Safeguards (EFS, in beta). Its options are **CloudFormation**, **Terraform**, and **Your own tooling**. Since this step's file has already been run, the developer can go straight to **Test setup**.

Clicking **Test setup** has Anthropic check the Amazon S3 bucket, its key, and the roles for Sealed Safety Data, then list anything to fix. It doesn't read any role's permissions or trust policy. Once the bucket passes, the developer selects it for each workspace that should use it.